The four Claude API authentication methods each match a place where code runs:

| Method | Use it when the code runs |
| --- | --- |
| CLI sign-in | On your own computer, as you work |
| Workload Identity Federation | In CI, or on a server or cluster with an identity provider |
| App Attest | In an iOS or macOS app |
| Developer API key | On a server with no identity provider, or in a tool that asks for a key |

An identity provider is a service that gives a workload a signed token saying what it is.